Anthropic's "The founder's playbook: Building an AI-native startup" says the most revolutionary result of AI as central infrastructure is to unblock non-technical founders who have subject matter expertise. Its reasoning concerns who gets to start companies. When the founding pool expands beyond people with engineering backgrounds, the playbook argues, startups get built by people with radically different lived experiences. Those founders solve real problems that the traditional tech-founder pipeline never prioritized, or perhaps never even noticed.